Information about remaining tokens reaches the advisor model from the server when its output is capped. In the Claude API's beta advisor tool (`advisor_20260301`), the advisor is the higher-intelligence model that an executor model consults for planning. The server places a remaining-tokens budget block in the advisor's prompt, with the purpose of having the advisor shape its own output toward the limit. The optional field that brings this about is `max_tokens` on the advisor tool definition.